User profiles, the Claude Platform records that separate one customer's Claude API requests from other traffic, are designed for anyone offering Claude in a product or service to people outside their own company. Gateways, routers and resellers are included in that group. An organization's own usage of Claude is a different case, and those requests don't need a user profile.